A city library system keeps separate Claude Platform workspaces for its catalog team and its events team. One developer's tagging script has to serve both, and she's deciding between two credentials or one.

A personal or service account Developer API key is scoped either to one workspace or to the organization. With one-workspace scope, the key works only in that workspace. It also stops working when its owner loses access to the workspace or the workspace is archived.

Organization scope lets one key work in several workspaces. In exchange, each Claude API request must name one workspace, in the `anthropic-workspace-id` header:

```http
POST /v1/messages
Authorization: Bearer YOUR_API_KEY
anthropic-workspace-id: YOUR_WORKSPACE_ID
anthropic-version: 2026-10-21
content-type: application/json
```

She chooses organization scope and sets the header to the catalog or events workspace on each call.